Claude Platform on AWS and Amazon Bedrock (bedrock-runtime) both offer the browser use tool, the toolset that lets Claude act on webpages in your application's browser, through the Messages API. Their model lists differ in the Claude Mythos family. Claude Platform on AWS names no Mythos model at all. Amazon Bedrock (bedrock-runtime) names two, Claude Mythos 5.2 and Claude Mythos 5.1. The Fable, Opus, Sonnet, and Haiku models listed for the tool are the same on both platforms.